Two product squads at a furniture retailer share one Google Cloud project. The chat assistant squad came first, and now the catalog description squad wants its Claude resources kept apart. Their engineer asks which workspace ID belongs in the Terraform provider block and how to get a new one.

On Claude Models on Google Cloud (Anthropic managed), the Anthropic Terraform provider's `workspace_id` argument can name the Default Workspace or another workspace. A squad that doesn't need separation can stay on the Default Workspace. For a separate one, there are two routes: create it in the Claude Console, or create it with the `anthropic_workspace` resource.

The Terraform route needs a separate configuration from the one that will use the workspace:

```hcl
resource "anthropic_workspace" "catalog" {
  name = "catalog"
}
```

This resource acts on the whole organization, so the account applying it needs `roles/claude.admin`. The new ID then goes in `workspace_id` beside `platform = "google_cloud"`.